The Vega platform, an agentic cyber defense system with Claude as a reasoning engine, completed a scan of more than 1 billion CloudTrail logs in 41 seconds, according to the Claude customer case study on Vega. Those logs spanned 17 AWS regions. The study compares the result with a manual baseline of 30 minutes.